The deal-screening skill in Anthropic's private-equity plugin records a "Deal type" for each opportunity it reviews. The field has five listed values: platform, add-on, recap, minority and carve-out. Claude fills it in during the first step of the workflow, when it extracts deal facts from the CIM (confidential information memorandum), teaser or description it has been given. The skill is published in the anthropics/financial-services repository on GitHub.